While testing an MCP client, a QA engineer named Lindiwe types the text `=?base64?literal?=` into a field that gets copied into a request header. Every character is ordinary ASCII, so the client sends it untouched, and the server tries to unpack it as encoded data.

The Model Context Protocol (MCP) Streamable HTTP transport, version 2026-07-28, closes this gap. It marks Base64-encoded header values with a sentinel pattern: they start with `=?base64?` and end with `?=`. A plain value that happens to look the same would be ambiguous, so clients MUST Base64-encode it too, even though it is pure ASCII. Lindiwe's test string has to go out as:

```text
Mcp-Param-Val: =?base64?PT9iYXNlNjQ/bGl0ZXJhbD89?=
```

When the server decodes that header, it gets back the original `=?base64?literal?=`. She files a bug asking the client's encoder to check for the pattern in addition to unsafe characters.